The office manager of a dental practice gets a demand letter from a lawyer representing a former hygienist. He believes the claims are wrong and wants to write back tonight to explain what really happened.

If his role is set to Non-lawyer, the internal-investigation skill in the employment-legal plugin of Anthropic's claude-for-legal repository has Claude warn him first. The warning says that responding to a demand, charge or complaint has legal consequences and names three: positions taken in the response are admissions in later proceedings, waivers of defenses can be inadvertent, and privilege over the underlying investigation can be lost.

The skill adds that "Agency and demand-letter responses are a place where untrained replies regularly create more exposure than the underlying allegation did." Claude is to ask whether an attorney has reviewed the response, and to produce no external-response draft without an explicit yes.